Changing the AWS region for a rate-limit lookup on Claude Platform on AWS changes the host that the request is sent to, because the region is one segment of the hostname `aws-external-anthropic.$AWS_REGION.api.aws`. It does not appear in the path. A script that fetches a workspace's limits therefore fills in two values, the region and the workspace ID, to build `https://aws-external-anthropic.$AWS_REGION.api.aws/v1/organizations/workspaces/$WORKSPACE_ID/rate_limits`. This address is the AWS form of the List Workspace Rate Limits endpoint.